No handoff is written at the end of the Claude Security plugin's attack-surface-analysis pipeline; a stand-alone report, given as the final message, closes it. Alongside that report, `findings/` and `inventory.md` are saved to local disk only, arranged as `SKILL.md` prescribes. The stage that produces these closing outputs is stage 3, the Configuration Interaction Audit, which examines dangerous combinations of runtime options.